A file sitting in `/mnt/session/uploads/` under a file ID, following the pattern `/mnt/session/uploads/<file_id>`, is one that was mounted without a chosen location. Claude Managed Agents (beta) falls back to that placement whenever the resource carries no `mount_path`. The Python SDK call below creates such a session from an existing agent, environment and uploaded file:

```python
session = client.beta.sessions.create(
    agent=agent.id,
    environment_id=environment.id,
    resources=[
        {"type": "file", "file_id": file.id},
    ],
)
```

Supplying `mount_path` replaces this default with a path the developer picks.